Suppose agents in a self-hosted Claude Managed Agents deployment started sessions and produced Files API outputs after the last backup was taken. Those outputs disappear, and the newer sessions' `/workspace` files go missing unless copied, once a database restore is performed. The cutoff for client writes is the moment the backup started. To keep this work, download the required Files API outputs before shutting down the new release, and copy the workspace files of sessions that postdate the backup.